Plausibility bands, the typical date ranges that the legal-clinic `deadlines` skill (Anthropic's claude-for-legal repository) uses to sanity-check entered due dates, are keyed by jurisdiction. They load from:

```
references/plausibility-bands/{state}.md
```

Here `{state}` is the two-letter code of the clinic's jurisdiction, taken from its `CLAUDE.md` configuration, and federal always loads alongside. The plugin ships `references/plausibility-bands/CA.md` fully populated and `references/plausibility-bands/IL.md` as a placeholder structure.